**Browser use tool: supported on Claude Opus 5.6**

The browser use tool serves tasks that take place inside webpages, and Claude Opus 5.6 supports it. For applications migrating from Claude Opus 4.7, 4.6, 4.5 or 4.1, this support is among the changes that come from models released after theirs, so it is a capability they gain with the move.